Claude Code is the tool that a developer uses to test and validate a Claude plugin before pushing it to GitHub and submitting it to Anthropic's directory. Run from the folder that contains a plugin named `expense-reports`, the first command starts a session with the plugin loaded, and the second checks it for syntax and schema errors:

```bash
claude --plugin-dir ./expense-reports
claude plugin validate ./expense-reports
```

The validate command doesn't run the directory's own checks, such as the README, license, and name checks. Those run from the **Validate** button in the developer portal.